A video-editing app lets users type commands like "trim the intro and add captions." It has 140 editing operations, and on Claude Sonnet 5.5 the developer wrote a pre-sorter that picked 20 of them per request to send with strict tool use.

That pre-sorter existed because Claude Sonnet 5.5 allows 20 strict tools in a request. Claude Sonnet 5.6 has higher schema complexity limits and allows 256, so all 140 operations fit at once.

Some checks come with the move. With strict tool use, Claude Sonnet 5.6 returns a 400 error for most keywords outside JSON Schema, such as `nullable`. A rare schema mismatch can end with the stop reason `schema_enforcement_failed` (Amazon Bedrock returns an error instead). The new tool list belongs in new conversations, because changing tools before a returned thinking block causes a 400 error by default.